Skipping the label when you create a custom Agent Skill is fine in the current Claude Skills API, since one is derived from the `name` in `SKILL.md`. Supplying your own leaves plenty of room: 255 characters, with duplicates allowed. Under the `skills-2025-10-02` beta header, the cap is 64 characters, each label must be unique per workspace, and the field is `display_title`. Without that header, the field to set and read is `display_name`.